Apps that run inside GitBook can extend its editor, add custom blocks, respond to events and link to external services through OAuth. GitBook calls these apps integrations. To build, develop and publish one with Claude, the GitBook plugin in the Claude Marketplace supplies a dedicated skill named build-integration.